The released Claude Fable 5.1 ran by itself on Anthropic's internal agentic-coding benchmark on October 7, 2026. Its effort level was `high`, which is that model's default, and it had one attempt at each of the 370 repository tasks. It solved 317 of them, as judged by the repositories' own tests, for a score of 85.7%. The run serves as a comparison point for the pairing in which Claude Fable 5.1 advised a Claude Opus 5.5 executor.